Applying to one of Anthropic's verification programs is the route to a restricted group of Claude models. The organization picks the program that covers its use case, such as the Cyber Verification Program, and submits an application there. Only organizations verified through these programs can use the models, which Claude's price tables mark as having limited availability. The models under this restriction are Claude Mythos 5, Claude Mythos 5.1 and Claude Mythos 5.2.